**I escape quotes in page titles before sending tab state, and now Claude gets extra backslashes. What am I doing wrong?**

You're escaping twice. In the Claude API's browser use tool (`browser_toolset_20260801`), the API escapes double quotes and backslashes in tab titles when it renders a `browser_state` block (your report of open tabs) into text for Claude. A title you pre-escape therefore arrives double-escaped, so remove that step. Truncating or dropping suspicious titles remains worthwhile, since titles come from the page.

Downloads reported in the block's `state_changes` field work similarly. A download entry's `url`, `path`, and `error` are quoted and escaped the way titles are, and because they also render into text Claude reads, treat them as untrusted.